**If it leaks: an exposure inventory for a Sign in with Claude app**

A confidential OAuth app for signing in with Claude (beta) handles several values, and they call for different care. This inventory goes through them one at a time.

**Client ID.** It appears on the app's page in the Claude Console once the app is created. It is public, and exposure needs no response.

**Client secret.** Apps that use this method generate it through **Create client secret** on the **Client authentication** tab, where it is displayed just once. It belongs on the back end, outside source code. In requests it is the body field `client_secret`, used instead of `client_assertion_type` and `client_assertion`; HTTP Basic authentication isn't an option.

**Client assertion.** This short-lived JWT comes from your identity provider, and your back end presents it as proof that a call to `auth.claude.com` is from your app. A stolen copy works for the thief until it expires. The defense is a short lifetime, inside the issuer's maximum of 1 hour by default.

**Other tokens from the same identity provider.** These matter when the match rule is loose. `auth.claude.com` accepts any token from the provider that fits the app's **Subject pattern** (tested against `sub`) or the claim conditions in **Advanced match options**. Suppose a pattern covers both the sign-in server and an unrelated batch job: the rule no longer singles out the sign-in server. Narrow it as far as the back end permits.

**Expected audience.** The Console reveals this on the **Client authentication** tab after you **Save** the signed-JWT settings. It is a value to copy precisely, because each client assertion must carry exactly that audience in `aud`.